**`HTTPS_PROXY` for a Linux host in Claude Desktop on 3P SSH remote sessions**

`HTTPS_PROXY` names the proxy for an SSH remote session in Claude Desktop on third-party (3P), where the Claude Code engine runs on an SSH host, when a Linux host reaches the inference endpoint only through a proxy. Set it under `env` in the SSH user's `~/.claude/settings.json` or in the host's Claude Code managed settings, not in a project's settings.

```json
{
  "env": {
    "HTTPS_PROXY": "http://proxy.example.com:8080"
  }
}
```

If this creates the host's first managed settings, also set `parentSettingsBehavior` to `"merge"` there. Otherwise they replace the policy that Claude Desktop supplies for sessions on that host.